Keeping one matter's files apart from another's is the default in the claude-for-legal commercial-legal plugin once matter workspaces are switched on: reading a different matter's files is forbidden unless `Cross-matter context` is `on`. Context and overrides come from the active matter's `matter.md`, and finished work is saved under `~/.claude/plugins/config/claude-for-legal/commercial-legal/matters/<matter-slug>/`. Anthropic wrote these handling rules for Claude into the matter-context instructions of the vendor-agreement-review skill.